**Get Bundle Target (Claude Tag API, beta)**

Get Bundle Target returns one Bundle Target, the object that represents a Claude Tag Bundle's attachment to a Slack channel or Slack workspace. It returns 404 when `target_id` is the identifier of another Bundle's Bundle Target, and also when the Bundle Target was detached.

```http
GET /v1/organizations/claude_tag/bundles/{bundle_id}/targets/{target_id}
```